To post the likely duplicates it has found for a GitHub issue in the anthropics/claude-code repository, Claude runs a comment script and passes the duplicates after a `--potential-duplicates` flag. Posting is the last action in the workflow and comes after an agent has filtered out false positives. The call is written as:

```
./scripts/comment-on-duplicates.sh --potential-duplicates <dup1> <dup2> <dup3>
```

It appears as step 5 of the dedupe command, `.claude/commands/dedupe.md`.